A request to `https://auth.claude.com/v1/oauth/revoke` in the Sign in with Claude beta can come back having unlinked nothing, either because the user's connection to the app had already ended or because the token fell outside the sign-in revocation rules. The fallback for a possibly active link is the Claude Console, or the user unlinking on claude.ai. The signal to check is whether `revoked_connection_ids` is empty; a response that ended a link contains its ID, as in `{"revoked_connection_ids": ["ocon_01HV9Z"]}`.